Two context windows are in play once a Claude Managed Agents session (beta) has an outcome, that is, a defined end result with a rubric of scoring criteria. The main agent builds the artifact in one. The other is kept apart so that the way the agent chose to implement things does not color the judgment of the result. The evaluator working in that second window is the grader, and the harness sets it up automatically when the outcome is defined.